**What thinking stripping removes and what it leaves**

Thinking stripping is the default on Claude Haiku 4.5 and, on platforms that still serve them, Claude Sonnet 4.5, Claude Opus 4.1, Claude Opus 4 and Claude Sonnet 4. It happens once a user message that isn't a tool result is sent, and it takes out only the earlier thinking blocks, which hold Claude's reasoning. The Claude API still processes the assistant's `tool_use` and text blocks, the user's `tool_result` and text blocks, and the prompt cache breakpoints that the developer placed in the request.